Within one memory store, no two memories share a location. Each memory, a text document, sits at a hierarchical address such as `/projects/foo/notes.md`, which begins with `/`, distinguishes uppercase from lowercase letters, and has a maximum length of 1,024 bytes. The Anthropic Terraform provider exposes this address through the `anthropic_beta_bedrock_memory` data source as the read-only attribute `path`.